**Sales reporting from live CRM data in Claude.ai**

A sales report needs current numbers, an interpretation of them and a presentable layout. Claude.ai covers all three in one conversation. Claude retrieves live figures from a connected CRM such as HubSpot, looks for trends, and synthesizes the results with the business context the user provides. The full report arrives in minutes, with no manual reformatting of data.

*Where the numbers come from.* A CSV file uploaded to Claude is a static snapshot: it shows the data as it stood at export time. A connector, which gives Claude access to one of the user's tools, reaches current data instead. When a report needs updating, a user with HubSpot connected asks Claude to pull the latest quarter's data and generate the report again, with no new export.

*What the report contains.* The output is a document that can be downloaded and edited. It has five kinds of content:

- an executive summary,
- data tables of key metrics with visual indicators, such as a color-coded comparison of Q4 against Q3,
- breakdowns for each segment, such as Enterprise, Mid-Market and SMB,
- trend analysis,
- actionable recommendations.

*How the numbers are shown.* Claude can build charts and graphs straight from the user's figures and place them inside the document. A month-by-month revenue trend chart or a bar chart comparing segments sits in the report itself, so a reader sees trends and comparisons immediately and never has to open a separate file.